A freelance translator opens Claude one morning in late December 2026 and scrolls through the model choices looking for the one she has used all year, Claude Sonnet 4.6. It isn't there, and she wonders whether her app is broken.

Nothing is broken. Anthropic removed Claude Sonnet 4.6 from the model selector in Claude, and from the model list in Claude Code, for some plans. In Claude this covered the Free, Pro, Max, and Ultra plans; in Claude Code it covered Pro, Max, and Ultra. Anthropic's recommended replacement is Claude Sonnet 5.5. She can pick it by clicking the model name next to the send button and choosing Sonnet 5.5, or by clicking "More models" if it isn't in the first list.